**Is fast mode on Claude Opus 5.5 pricier than on the older Claude Opus 5? And how do Fable and Mythos compare?**

Claude Opus 5.5 is the cheaper of the two. Fast mode (`speed: "fast"`) prices per million tokens (MTok) are:

| Model | Input | Output |
| --- | --- | --- |
| Claude Opus 5.6 | $8 USD | $40 USD |
| Claude Opus 5.5 | $8 USD | $40 USD |
| Claude Opus 5 | $10 USD | $50 USD |
| Claude Fable 5.2 | $16 USD | $80 USD |
| Claude Mythos 5.2 | $16 USD | $80 USD |

Fast mode for Claude Opus 5 is in research preview. On Claude Models on Google Cloud (Google managed), these figures don't apply because Google Cloud sets fast mode prices. Prompt caching and data residency multipliers apply on top.